If a capability is missing from the Cargo feature table on Anthropic's Rust SDK page, the table alone does not settle whether the beta `anthropic` crate offers it. The table covers the Admin API, schema derivation for structured outputs, cloud platform clients, OpenTelemetry spans, a mock client and system TLS, and the crate has other optional features beyond those. To see them, open the crate's reference on docs.rs: https://docs.rs/anthropic.